**My instinct is to paste my project into an AI and see what happens. Is there anything I should do first?**

Yes, according to AI Fluency for Scientists, the beta course on Claude Academy. Its opening section, "Lay the groundwork," advises making a plan before you give an AI your work. That plan has two parts: how you will collaborate with the AI, and what data you feel comfortable sharing with it. By the end of that section, a learner understands different approaches to collaborating with AI and has rules for what they want to share.